A manufacturer runs its maintenance-manual assistant on two clouds. The AWS spending report omits workspaces from one region, and the Google Cloud team is unsure which permissions to request.

Claude Platform's Usage and Cost Analytics API (beta; `/v1/organizations/analytics/usage` and `/v1/organizations/analytics/cost`) is authorized differently on each, and Admin API keys work on neither.

On Claude Platform on AWS, the IAM actions `ListAccountUsage` and `ListAccountCost` authorize the calls. Each request covers only the workspaces in its endpoint's region, which explains the omission. The report needs one request per region in use, with the results merged.

On Claude Models on Google Cloud (Anthropic managed), requests go to the organization-level base URL with Google Cloud credentials. The `usageAnalytics.list` permission covers `/usage` and `costAnalytics.list` covers `/cost`. The only predefined role that grants them is `roles/claude.admin`.